**What Max subscribers gained on December 15, 2026**

Max subscribers got the ability to create their own profile page on Claude, according to an Anthropic changelog entry dated December 15, 2026. Ultra plans also include this capability, and the entry says it comes with Max plans as well. The capability is called Claude profiles and usernames, and Anthropic labeled it a beta release.